`elicitation/create` is the Model Context Protocol (MCP) method a server uses to request additional information from the user via the client. In the 2026-07-28 specification, its `params` value has the type `ElicitRequestParams`, a union of two shapes. `ElicitRequestFormParams`, whose mode is `"form"`, gathers non-sensitive information through a form in the client. `ElicitRequestURLParams`, whose mode is `"url"`, gathers information through a URL instead. The specification illustrates URL mode with sensitive data: a request asking the user to provide an API key.